A prefilled assistant turn, placed as the final message of a Messages API request, makes Claude Opus 5.6 return a 400 error. This pattern is called prefill, and losing it is a breaking change for applications migrating from Claude Opus 4.5 or Claude Opus 4.1. There are two replacements to choose between: structured outputs, which hold the response to a schema, and instructions written in the system prompt.